**`title` and `description` on MCP tools**

`title` and `description` are two text fields of a Model Context Protocol (MCP) tool object in protocol version 2026-07-28, and they do different jobs. `title` is a human-readable display name that a client can show to its users. `description` is a detailed explanation covering what the tool does and when to use it. A weather tool returned by `tools/list` carries both (its `inputSchema` is not shown here):

```json
{
  "name": "weather_current",
  "title": "Weather Information",
  "description": "Get current weather information for any location worldwide"
}
```